Lucía is a freelance web developer with a Claude Max subscription. She copied an example workflow so Claude can answer requests in her repository, but it expects an API key and she doesn't have one.

The Claude Code GitHub Action can authenticate with a Claude subscription instead, through an OAuth token available on Pro, Max, Ultra, Team, and Enterprise plans. Lucía runs `claude setup-token` locally and stores the result as a repository secret named `CLAUDE_CODE_OAUTH_TOKEN`. Then she replaces the `anthropic_api_key` line in the workflow:

```yaml
- uses: anthropics/claude-code-action@v1
  with:
    claude_code_oauth_token: ${{ secrets.CLAUDE_CODE_OAUTH_TOKEN }}
```

The same swap works in any of the Action's examples that show API key authentication. The token is tied to the subscription of the person who generated it. For a secret shared across an organization's repositories, use a Claude Console API key that keeps working after its creator leaves.